A freelance developer, Arjun, is wiring a travel planner to Model Context Protocol (MCP) tools. One question can need several lookups in a row, yet he doesn't want a session that keeps requesting lookups forever.

The `process_query` method in the Python "Build an MCP client" tutorial (MCP Python SDK 2.4.0 or higher, Anthropic Python SDK, model `claude-haiku-5-5`) uses a bounded loop. It appends the query to `self.messages`, then calls the Messages API on each pass:

```python
MAX_TOOL_TURNS = 10

self.messages.append({"role": "user", "content": query})
for turn in range(MAX_TOOL_TURNS + 1):
    response = self.anthropic.messages.create(
        model=ANTHROPIC_MODEL,
        max_tokens=MAX_TOKENS,
        system=SYSTEM_PROMPT,
        messages=self.messages,
        tools=self.tools,
    )
    # ... handle the other stop reasons ...
    if turn == MAX_TOOL_TURNS:
        final_text.append(f"[Stopped after {MAX_TOOL_TURNS} tool-use turns]")
        break
    # ... run the requested tools ...
```

If Claude is still asking for tools once the limit of 10 is reached, the client stops and tells the user it stopped after that many tool-use turns.